Getting a dependable tool call out of Claude Mythos 5.2 takes an explicit instruction, `strict: true` on the tools, and `tool_choice` set to `auto`; JSON outputs are the other option. Where the organization uses customer-managed encryption keys, strict tool use and JSON outputs are unavailable for Claude Mythos 5.2, which leaves `auto`, the instruction, and validation of the tool input in application code. These approaches take the place of the forcing values `any` and `tool`, which Claude Opus 5 accepts and Claude Fable 5.2 rejects with a 400 error.